**Q: I ran `touch ~/.srt-settings.json` to fill in later and now `srt` won't launch Claude Code at all. Bug?**

That's intended behavior. The sandbox runtime (`@anthropic-ai/sandbox-runtime`, a beta research preview) refuses to start when its settings file exists but is empty, unreadable, or invalid. The rule applies equally to `~/.srt-settings.json` and to a file supplied with `--settings`. It also won't start if `--settings` names a file that doesn't exist. Fill your file with valid configuration and try again. A missing `~/.srt-settings.json` with no `--settings` flag is handled differently: the runtime does start, with network access blocked and writes confined to built-in runtime paths.